Before editing the requirements for a school timetable assistant, a developer is about to type a version number for the Python Claude client from memory. A wrong guess would leave the build with a requirement that cannot be installed.

When upgrading the `anthropic` Python SDK from 0.x to 1.x, the published releases should be checked before any pin is written. Either command does it:

```bash
pip index versions anthropic
curl -s https://pypi.org/pypi/anthropic/json
```

With the `curl` command, the version numbers are the keys under `releases`. The listing confirms that a 1.x release exists and shows the newest 1.x, which is the version to target. If no 1.x release appears, the upgrade stops there and the requirement stays unwritten.